**Test plan: a tool cost estimator for Claude API requests**

The estimator predicts fixed tool overhead and flags code execution charges. It models the tool use system prompt, which the API adds automatically and bills when a request has at least one tool. That prompt's size depends on the model and on `tool_choice`.

**Fixture: prompt tokens when `tool_choice` is `any` or `tool`**

| Tokens | Claude models |
| --- | --- |
| 804 | Opus 4.7 |
| 589 | Opus 4.6, Sonnet 4.6 |
| 588 | Opus 4.5, Sonnet 4.5, Haiku 4.5 |
| 474 | Sonnet 5 |
| 410 | Opus 4.8 |
| 406 | Opus 5, Haiku 5.5 |
| 315 | Opus 4.1, Opus 4, Sonnet 4 |

**Cases**

1. With no `tools` and tool choice `none`, expect 0 extra system prompt tokens.
2. With `any` on Claude Opus 5.6, Opus 5.5, Sonnet 5.6 or Sonnet 5.5, expect "no listed count", not a guess.
3. With the bash tool and `any` on Claude Opus 4.8, expect 735 tokens: 410 plus the 325-token bash definition used by Claude 4.7 and later models and Claude Mythos Preview.
4. With the bash tool and `tool` on Claude Haiku 4.5, expect 832 tokens: 588 plus the 244-token definition used by Claude 4.6 and earlier models. Cases 3 and 4 exclude stdout/stderr output, error messages and large file contents, which cost more tokens.
5. With code execution plus `web_search_20260209` or `web_fetch_20260209` (or a later version), expect no code execution charge beyond standard input and output tokens.
6. With code execution and neither web tool, expect a flag for execution-time billing.
7. Given this part of a response's `usage` object, expect recorded code execution usage of 1:

```json
"server_tool_use": {"code_execution_requests": 1}
```